`before_id` and `after_id` are the list cursors of the Claude Files API under the `files-api-2025-04-14` beta header. After an integration drops that header, sending either cursor returns a 400 error, so loops built on them must be rewritten. The list response also changes form:

```text
With the header:    { data, has_more, first_id, last_id }
Without the header: { data, next_page }
```

Replacements are passing `next_page` back as the `page` query parameter, using the SDK auto-pagination helpers, or requesting up to 100 specific files with `ids[]`.